A commercial counsel is handed an agreement whose secrecy duty never ends, and she needs a counteroffer that still respects the other side's most valuable information. The `/triage-nda` skill in the Legal plugin of Anthropic's knowledge-work-plugins repository lists this issue as a perpetual confidentiality obligation.

Its standard position is a term of 2-5 years from disclosure or termination, whichever is later. The skill allows that trade secrets may warrant protection for as long as they remain trade secrets.

The redline approach follows from those two points. The perpetual obligation is replaced with a defined term, and the counterparty is offered a trade secret carveout, an exception that gives qualifying information longer protection. Counsel can therefore propose an end date for ordinary confidential information while trade secrets stay covered beyond it.